**Worked example: three bug reports on a Zoom Contact Center iOS build**

Suppose a developer has three open reports against an iOS app that integrates Zoom Contact Center. Each one matches an entry in the iOS troubleshooting page of the contact-center skill in the partner-built Zoom plugin for Claude (GitHub repository anthropics/knowledge-work-plugins).

*Report 1: "The service starts, but no screen shows up."* The plugin lists missing `fetchUI` handling or a wrong navigation presentation path as the cause. The developer looks for the `fetchUI` handling, follows the returned view controller through the navigation code, and makes sure it is pushed or presented on the main thread.

*Report 2: "The rejoin link reaches the app, but rejoining fails."* For this symptom the plugin gives two candidates, a mismatched URL scheme or an uninitialized context. Its advice is about order as well as content: the URL types config, the rejoin URL settings and the context setup should all be verified before the rejoin API is called. The developer goes through those three in turn.

*Report 3: "Our error handling uses only the deprecated callback."* The plugin calls this error callback signature drift, meaning that the app implemented only the deprecated signature of the error callback. The prescribed fix is to implement this one:

```
onService:error:detail:description:
```

The developer adds it and, following the plugin's guidance, keeps compatibility wrappers as needed.

The three fixes land in different places: the presentation code for the first report, URL and context setup for the second, and the error callback implementation for the third.